Lars, a DevOps contractor, copied a 60-second silence alarm from his client's Claude Code session hosts to the process that launches them. The copy goes off whenever a launch script runs long.

The client runs a Claude Code self-hosted environment (public beta, Team and Enterprise plans). Runners execute sessions, and the optional orchestrator starts runners as sessions queue. The orchestrator's poll loop waits on hook execution, so the runner's 60-second threshold is too tight for it. The sample Prometheus alert `ClaudeOrchestratorPollStale` uses 90 seconds, holds for 2 minutes, and has warning severity.

```yaml
- alert: ClaudeOrchestratorPollStale
  expr: claude_code_self_hosted_orchestrator_last_poll_age_seconds > 90
  for: 2m
  labels: {severity: warning}
  annotations:
    summary: "Orchestrator {{ $labels.pod }} has not polled in >90s (poll loop waits on hook execution)"
```

The 90 seconds suits default settings. The threshold belongs above `--hook-timeout` plus a margin. This metric counts from the last poll attempt, successful or not, so Lars pairs it with `connected` to catch failing polls.